**A 307 is only a temporary redirect. Surely Claude Managed Agents webhooks will follow that one to my new URL?**

They won't. Anthropic doesn't follow any redirect from a Managed Agents (beta) webhook endpoint, temporary or permanent. The first `3xx` response sets the endpoint to `disabled` immediately, with the reason `auto-disabled: endpoint URL returned a redirect (3xx)`, and that delivery isn't retried.

To change where events go:

1. Add a new endpoint with the new URL, subscribed to the same event types.
2. Delete the old endpoint.
3. Set `ANTHROPIC_WEBHOOK_SIGNING_KEY` to the new endpoint's `whsec_` secret, since it has its own. That secret appears only once, at creation, so store it then.